**Q: The customer beat me to it and removed our app on their Linked platforms page before the move to their other Claude org. Do I still unlink, and what's left?**

Skip your own unlink, since theirs already did the job. Send them to approve again with the same user profile and scope, for the other organization. Then store the new `connection_id` in place of the old one, plus the new OAuth tokens if you use them. The profile shows **Linked** again, now through the other organization. The spend cap that the first organization had for your app doesn't carry over.

Linked billing is part of Claude Platform OAuth, a beta that can change and might not suit production use.